Aisha's Claude Code extension builds on a plugin that a teammate wrote, one that adds extra methods for other extensions to call. She wants her editor to know about those methods, and she has been messaging the teammate to ask what they look like.

Her extension is a mod: a Claude Code plugin with hooks that run on events, available from v2.1.287. Hooks reach outside themselves through the mods API, named `$`, and a plugin can add to it.

Claude Code writes TypeScript declarations into the mod's `.claude-plugin/types/` directory when it loads the mod from `--plugin-dir` in an interactive session, or loads a mod that Claude wrote. Among them is one directory for each plugin that the mod's `plugin.json` lists under `dependencies`. The directory carries that plugin's name, and the `index.d.ts` inside declares what the plugin adds to the mods API. With the teammate's plugin listed there, Aisha reads that file.